An organization on Claude for Enterprise that wants Claude Code prompts and responses processed without being stored starts by reaching out to Anthropic sales or its account team. From there the account team files an internal request, Anthropic reviews it, and eligibility has to be confirmed before anything is turned on. What gets enabled is Zero Data Retention (ZDR), and each enablement action is recorded in an audit log.